**A mid-turn `thinking` change and its three silent effects**

The `thinking` parameter of the Claude API controls Claude's reasoning, and altering it between a tool call and the matching tool result raises no error. Three things follow instead:

1. The API serves that request with thinking off.
2. It can strip thinking blocks that would otherwise leave the turn invalid.
3. Cached messages miss.

A tool loop is one assistant turn that runs with one setting, so finish it before making the change.